**The role AWS plays in different Claude deployments**

The phrase "Claude on AWS" covers several arrangements, and Amazon Web Services (AWS) has a different job in each. Anthropic's webinar "Enterprise Transformation with Claude on AWS: Paths to Production" describes these arrangements as paths. Three of them show how the role varies.

With Claude Enterprise in AWS Marketplace, the role that Anthropic names for AWS is billing. A company rolls out the full Claude Enterprise product, including single sign-on (SSO), admin controls and native integrations, and the charges for seats and for usage come through AWS.

Claude on Amazon Bedrock gives AWS the job of serving the model. Anthropic describes this path as "Claude served by AWS, so AWS stays the sole data processor." By Anthropic's account, having AWS as the only processor matters for regulated industries, for strict data residency and for workloads isolated in a virtual private cloud (VPC).

A third arrangement, Claude Desktop on Amazon Bedrock, joins the Claude desktop app to Bedrock. The customer points the app at its own Bedrock, which keeps prompts and outputs inside the customer's AWS boundary. Two of the paths therefore carry the Bedrock name: one that teams build on, and one that deploys the desktop app.

These paths do not exclude one another. Anthropic's page for the webinar says that most enterprises end up running more than one, and it lists the reasons among the topics covered. The session also takes up which path fits which workload, and it shows Claude Code running live on each path.